Devon, a physiotherapy clinic's office manager, pays for a Claude plan. A note-taking app lets him log in with his Claude account, and he assumes his plan will now cover the app's charges.

It won't. Sign in with Claude, a beta feature, only confirms who he is. The app can't use Claude for him, can't use his Claude plan, and can't bill him through Claude. Anything the note-taking app charges, it bills separately.

Devon may be thinking of linked billing, which is a different feature. Linked billing lets an administrator pay for an app's Claude usage from a Claude Console organization. Clicking "Continue with Claude" and "Authorize" to sign in is not linked billing. For questions about his bill with the note-taking app, Devon contacts that app's team.